**Q: For overnight Claude Code jobs I've always set `CLAUDE_CODE_MAX_RETRIES=100` to ride out API outages. Still the right approach?**

No. `CLAUDE_CODE_MAX_RETRIES` overrides how many times Claude Code retries a failed API request, with a default of 10, but it has been capped at 15 since v2.1.186. On its own, your 100 no longer buys 100 retries. Retrying can also stop earlier than the configured count on `529` overloaded errors.

For an unattended session that has to wait through a longer outage, set `CLAUDE_CODE_RETRY_WATCHDOG` instead. As of v2.1.199, that variable raises the default retry count and removes the cap. Keep `CLAUDE_CODE_MAX_RETRIES` for adjustments within the cap of 15:

```bash
export CLAUDE_CODE_MAX_RETRIES=15
claude
```